A city parks department drafts trail guides and event programs through Claude in Microsoft Foundry. Its developer would like the long guides written more quickly and is looking for a per-request switch to flip.

On Foundry, fast mode is chosen through the deployment, not through a request field. Fast mode is the premium-priced configuration that runs the same model at up to 2.5x the output tokens per second, and on Foundry it has its own model IDs:

| Model | Fast mode model ID |
| --- | --- |
| Claude Opus 5.5 | `claude-opus-5-5-fast` |
| Claude Fable 5.2 | `claude-fable-5-2-fast` |
| Claude Mythos 5.2 | `claude-mythos-5-2-fast` |

If the guides are written by Claude Mythos 5.2, the developer sends those requests to a deployment of `claude-mythos-5-2-fast` and omits the `speed` field, because the deployment sets the speed. This differs from the Claude API, where a Messages request opts in with `speed: "fast"`.